"How Lovable scales with Claude", a webinar by Anthropic and Lovable, covers how Lovable evaluates large language models (LLMs) and implements them in production to support diverse user personas. It also addresses what Lovable measures in terms of performance, and how the company develops with Claude to ship the best outcomes for its customers in velocity and code quality.